**What decides where a vault environment variable credential can be used?**

*I allowed only my orders API host in the environment. Does that mean the agent can't do anything harmful with the orders key from the vault?*

No. Allowing just that host narrows where traffic can go, but the agent remains able to use the credential on the host you allowed.

In Claude Managed Agents (beta), a vault environment variable credential has three limits:

1. The hosts that the credential itself allows.
2. Its injection location.
3. The allowed hosts of the environment.

Each does its own job, and setting one does not make up for leaving another loose. None of them reduces what the key may do at your orders API, either. Restrict those permissions at the service that issued the key.